Passing `--settings`, or allowing a git command, the `Skill` tool or a GitHub MCP tool, is forbidden when handing extra Claude Code arguments to a CI security scan through `claude_args`. At the workflow level, three constructs are also off limits, namely `pull_request_target`, `uses: ./...` and `services:`, and the job must start no server. These prohibitions are Anthropic's rules for the Claude Security GitHub Action.